# Questions that come up before adding a server to a Claude Enterprise MCP tunnel

**What has to change for Claude to reach one more MCP server?**
Two things change, in two places. The tunnel stack, meaning the tunnel components that you run on your clusters or hosts, gets a new route, which maps a name to the server's internal address. In claude.ai, a person with the Owner or Primary Owner role adds a custom connector for that server.

**The server already has a route. Do I repeat everything?**
No. When the route exists and only the connector is missing, adding the connector is the whole job.

**Our tunnel dates from the research preview. Does that matter?**
Yes. Read the guide called Upgrading from research preview before you add anything. Open the tunnel's page in claude.ai to check: a research preview tunnel carries a **Beta** badge, shows **Beta token**, or lacks a **Connect tokens** section.

**What can a route be called?**
Names are limited to lowercase letters, digits, and hyphens. `billing-v2` qualifies, while `Billing_V2` does not.

**What does the internal URL look like?**
It follows `scheme://host:port` and stops there, with no path. A URL that starts with `https://` has one more requirement: the proxy settings must have `include_system_cas` or a mounted `ca_file`.

**How few and how many routes can a tunnel have?**
The stack needs one route at minimum. The upper bound is 100. Past that number the tunnel client can't connect, and the failure takes down every route, including the ones that worked before.